A helpdesk lead at a design agency keeps getting asked which roles each team holds in Claude. He has been answering from an old wiki page and wants a generated report.

The Claude API supplies the mapping through List Compliance Groups, `GET /v1/compliance/groups`. Each group in the response's `data` array has a `roles` field containing the role IDs assigned to that group, as an array of strings:

```json
{
  "name": "Engineering Team",
  "roles": [
    "rbac_role_01SGBg3kEnZrdsVR2QmyJbvD",
    "rbac_role_01HtCd4mFoAseWS3RnzKcwE7"
  ]
}
```

Only two of the group's fields appear here. The entries are IDs, so his report lists values like `rbac_role_01SGBg3kEnZrdsVR2QmyJbvD` beside each group name. The field can also be null, and his script must check for that before looping over it.